An event planner won't touch her conference project again until the autumn, and she worries that its conversations will be cleaned up while she's away. In Claude Desktop on third-party (3P) 20.10192.0 or later, automatic deletion normally removes a project's chats and tasks once nobody has used the project for the retention period, but a few things hold them longer.

A scheduled task in the project that is on keeps the chats and tasks, unless the administrator has set `scheduledTasksEnabled` to `false`. A reminder that she sets on one of the project's threads also keeps them, until the period has passed after the time of the reminder. A reminder dated for the autumn therefore fits her case.

In Claude Desktop 20.12914.0 or later, a reminder that Claude set in one of the project's tasks has the same effect.